**Hi, first project here! I'm using Claude Haiku 4.5 with a couple of tools and might try Claude Sonnet 4.6 later. How many tokens does the API add by itself?**

With at least one tool in the request, the Claude API adds a system prompt that enables tool use. On Claude Haiku 4.5 it is 496 tokens when `tool_choice` is `auto` (the default) or `none`, and 588 tokens when it is `any` or `tool`. On Claude Sonnet 4.6 it is one token longer: 497 or 589.

Claude Opus 4.6 shares the 497 and 589 counts. Claude Opus 4.5 and Claude Sonnet 4.5 share 496 and 588, although Claude Sonnet 4.5 is retired except on Amazon Bedrock (bedrock-runtime). Your tool definitions, calls and results are counted separately.